**Sending gateway telemetry to your observability stack**

A Claude apps gateway can pass OTLP telemetry on to your own observability stack. You describe each destination with an address, such as `https://otel.internal.example.com:4318`, and the headers to send with it, such as `Authorization: Bearer ${OTEL_TOKEN}`. The `${OTEL_TOKEN}` reference is resolved from the environment at boot. These `url` and `headers` pairs form a list, so several destinations are possible, and the list goes under `forward_to` in the `telemetry` section of `gateway.yaml`.

```yaml
telemetry:
  forward_to:
    - url: https://otel.internal.example.com:4318
      headers:
        Authorization: Bearer ${OTEL_TOKEN}
```